Month-end reconciliation is puzzling Hana, who tracks software costs for a nonprofit. Her organization is closer to its cap for Claude in Slack than the channel rows on the usage page suggest when she adds them up.

One source of such a gap in Claude Tag is one-to-one DMs from Slack members who haven't connected a Claude account. For a limited time those DMs bill to the organization's usage balance, and that usage counts toward the organization's spend limit. The per-channel breakdown at `claude.ai/admin-settings/usage/claude-tag` lists channels only, so this DM usage doesn't appear in it.

Hana shouldn't treat the sum of the channel rows as everything counted against the organization-wide limit. For a view that includes direct messages, the Analytics dashboard at `claude.ai/analytics/claude-tag` shows DM versus channel spend and is refreshed once a day.